**We already show participants through the Zoom Video SDK Canvas API. I assume we can record or run an AI model off that same canvas?**

No. According to the comparison in the partner-built Zoom plugin's Windows guide, in Anthropic's knowledge-work-plugins repository, the Canvas API (the path where the SDK renders directly to your window) supports none of these four capabilities: frame access, custom effects, AI processing and recording. The Raw Data Pipe, the self-rendered path, supports all four, and the frames that it gives you are in YUV420 format. Recording or AI work therefore needs a Raw Data Pipe subscription, which can run alongside the canvas.